At a media company, nobody starts Claude Code runners by hand; they are launched automatically. Diego, the site reliability engineer, has a service that verifies each session token, so these runners must sign up with Anthropic directly. He needs to know where the setting goes.

When an orchestrator starts Claude Code self-hosted runners through a `spawn-runner` hook, opting out of registration through the self-hosted Agent Proxy takes three steps:

1. Reopen the runners' direct access to the Anthropic API.
2. Set the `--no-agent-proxy-session-tokens` flag on the orchestrator.
3. Have the `spawn-runner` hook set this variable on each runner it starts:

```bash
SELF_HOSTED_RUNNER_NO_AGENT_PROXY_SESSION_TOKENS=1
```

Sessions still go through the proxy, but with tokens that also work without it. While direct access stays open, they can also reach the Anthropic API without the proxy.